**Sonnet 4.5 to Sonnet 4.6 migration in Claude Code 2.1.69**

Claude Code 2.1.69, a release of Anthropic's agentic coding tool, changed the model in use for some subscribers. Users of Sonnet 4.5 on the Pro, Max and Team Premium plans were automatically migrated to Sonnet 4.6. Those three plans are the ones the Claude Code changelog names for this migration.